`@zoom/videosdk` is the npm package for the Zoom Video SDK for Web, Zoom's JavaScript library for custom video sessions in the browser. The `video-sdk/web` skill in the Zoom plugin for Claude marks npm as the recommended installation route. After installation, the package's default export is imported under the name `ZoomVideo`.

```bash
npm install @zoom/videosdk
```

```javascript
import ZoomVideo from '@zoom/videosdk';
```